**Choosing which Claude projects are visible to Claude Duet**

A person with several Claude projects may want only some of them available when working through Claude Duet, and that choice is theirs: they pick the projects it sees. Projects exist in a classic version and in a new version that is rolling out in beta. If a project is a classic one, sending messages to it is something Claude Duet cannot do.